**What stays fixed and what varies when Claude runs on several platforms**

An application that reaches Claude through both the Claude API and a platform such as Claude Platform on AWS has two separate questions about each experimental feature. The first is whether the platform accepts it, and the answer can be no, because platforms differ in which betas they take. The second is what to call it, and that answer never varies among the platforms that do accept it. The string that stays constant is the beta name.